The Function integration in Claude, also called the Function Health connector, comes with a safeguard for users who have other connectors integrated. In conversations where Function data is being discussed, Claude requires the user to consent to each integration. The requirement protects sensitive health data from being shared inadvertently with those other connectors.